**End-to-end check of an MCP tool in a Claude chat**

To learn whether an MCP server receives the arguments it should, and whether its result reads well to a Claude user, a developer triggers an actual tool call. That takes a chat request that requires one of the server's tools, plus approval when Claude asks for it. Afterward the developer inspects the request on the server and reads the result in Claude. The custom connector must first be switched on in that chat, from **+ > Connectors**.